Midway through a long chat about restoring an antique clock, a hobbyist's question is refused, and the workshop assistant's code resends it to a second model, which answers. Now the hobbyist types a follow-up. The developer's draft code routes this new turn back to the original model, since that is the default in the config, and she wonders whether that is the intended design.

In Claude Platform's pattern for retrying a refused request on another model, it isn't. The pattern has three parts: detect the refusal in your own code, send the request to a second model, and keep the conversation there. The third part answers her question. Once the retry has moved to the second model, later turns of that conversation stay with it, so her code should remember the switch for that chat and send follow-ups to the second model.